**Q: I've tuned my Bash allow and deny patterns carefully. Do I need a second set for the scripts Claude Code runs as background watches?**

No. When the Monitor tool runs a command, Claude Code applies the same permission rules as for Bash, so the `allow` and `deny` patterns you've set for Bash cover those commands too.

Auto mode changes one thing. While it's active, Claude Code sets aside allow rules that name `Monitor` itself, along with the other broad allow rules it drops. The auto mode classifier then reviews Monitor commands the same way it reviews Bash commands, so a `Monitor` allow rule doesn't exempt them from that review.